TypeScript's `setMessagesParams()` replaces the request parameters of the Claude SDK tool runner (beta), and the current values can be read at `runner.params`. Called inside the loop, it does more than update settings: like `pushMessages()`, it tells the runner that you are managing state. The assistant message and tool result from that iteration are dropped, and the next request is sent with your state. This holds even for a call that touches nothing but the token limit:

```typescript
runner.setMessagesParams((params) => ({ ...params, max_tokens: 2048 }));
```